**My client is cost-sensitive. When I list ways to speed up their Claude API product, should I quietly drop options like fast mode?**

Keep them, if they fit the workload. Several latency levers cost more money, among them fast mode, pre-warming, a longer cache duration, keep-alives, hedged requests, concurrent subagents, a larger model and a higher effort level. A paid lever that matches where the wait is keeps its line on the shortlist, marked as costing more. Hiding it is as wrong as pushing it.

Wherever the list states prices, give that lever's price as well, taken from current pricing. If it exceeds the limit your client set, describe it with its price and label it "above your cost limit" instead of removing it.